Learning by reading working code suits a developer who is planning a campsite-availability checker. Where can she find real projects that connect Claude to a browser or desktop through a provider's driver?

Three partners keep code on GitHub for the browser and computer toolsets, which are in beta in Anthropic's Python and TypeScript SDKs. A driver is the class that operates the browser or desktop for the toolset.

- The Browser Use quickstart is in `browser-use/browser-use`, under `examples/integrations/toolsets-for-claude`.
- The Browserbase toolset has its own repository, `browserbase/claude-cua-toolset`.
- The E2B example is in `e2b-dev/e2b-cookbook`, under `examples/anthropic-computer-use-orangehrm-js`.

When she adapts one and points a driver at anything but a throwaway browser, two steps come first. She should write a URL policy, since the SDK checks no URL without one, and use a profile free of any sign-in she wouldn't hand to Claude.